# Decision Guide: Fork or Defined Subagent in Claude Code?

Claude Code can delegate to a fork, which copies the parent conversation that launched it, or to a non-fork subagent built from a definition file. Three questions settle most cases.

**How much background does the task need?** Choose a fork when the work depends on what has been discussed, because it carries the full history. A non-fork subagent has a fresh context with the prompt passed to it, which suits a job you can state in a few lines.

**Does the worker need its own instructions or tools?** A fork's system prompt and tools are always the parent's. A non-fork subagent gets both from its definition file, filtered for background runs. Anthropic's example `debugger` shows the benefit:

```yaml
name: debugger
tools: Read, Edit, Bash, Grep, Glob
```

This list lets it analyze a problem and repair it. Edit is present because fixing a bug means modifying code; the example code reviewer leaves that tool out.

**Should it run on a different model?** A fork stays on the parent conversation's model. A non-fork subagent follows the subagent model order, and its definition can name a model. The example `data-scientist`, a domain-specific subagent for SQL queries, BigQuery operations, and data insights, does so:

```yaml
name: data-scientist
tools: Bash, Read, Write
model: sonnet
```

It sets `model: sonnet` explicitly for more capable analysis.

| Situation | Pick |
| :- | :- |
| Drafting tests for changes just discussed | Fork |
| Recurring bug fixing with a set tool list | Defined subagent such as `debugger` |
| SQL analysis with a named model | Defined subagent such as `data-scientist` |